MSApps Java LSP, a plugin that brings Java code intelligence to Claude, is filed under two categories in the Claude marketplace: Engineering and Code. Its listing shows the developer tier as Verified. That label concerns who made the plugin, since Verified plugins come from developers whose identity Anthropic has verified. The developer named on the listing is MSApps.